`api.anthropic.com` is the host that a Claude Code self-hosted environment (public beta, Team and Enterprise) contacts for its traffic to Anthropic. That traffic is outbound HTTPS and covers queue polling, the session's event stream, and, by default, model inference. Sessions can also reach a short list of further hosts given in the network requirements. Internal services are reached from inside your network, and so is your git host when it is internal. Anthropic never connects into your network.